Publishing a new version of an agent in Claude Managed Agents sends the `agent.updated` webhook, whereas an update that yields no new version does not. Creating, archiving and permanently deleting an agent send `agent.created`, `agent.archived` and `agent.deleted`. These beta webhooks describe agents as workspace resources, so they should not be confused with the agent events that appear on a session's event stream.